# How to Present the AI Fluency for pK-12 Train the Trainer Deck

These steps are for a facilitator leading an AI Fluency workshop for pK-12 educators from the Claude Academy course "AI Fluency for pK-12: Train the Trainer". The deck is the set of workshop slides, and the facilitator guide is the set of notes that goes with them.

1. **Open the right lesson.** Go to "Deck and facilitator guide". The slides and the guide share this one lesson. The learner workbook for participants is elsewhere, in the last lesson of the course.

2. **Personalize your introduction.** Edit the slide titled "Meet your facilitator". Your changes are saved in your browser.

3. **Switch on speaker notes.** With the notes toggled on, the facilitator guide appears directly under the slide while you present. It shows the key points and the activity setup for each slide.

4. **Move through the slides.** Three controls are available:
   - the Back and Next buttons
   - the arrow keys on your keyboard
   - the "Jump to section" menu

5. **Save a copy if you need one.** The Download menu in the same lesson exports the deck and the facilitator guide, either as a PDF or as an HTML file. A downloaded copy lets you present offline or print handouts.